**Reading a 200 response with `vault_deleted`**

HTTP 200 with the following JSON confirms that the vault `vlt_011CZkZDLs7fYzm1hXNPeRjv` has been deleted:

```json
{"id": "vlt_011CZkZDLs7fYzm1hXNPeRjv", "type": "vault_deleted", "vault_id": "vlt_011CZkZDLs7fYzm1hXNPeRjv"}
```

The ID appears in both `vault_id` and `id`, and `id` is the deprecated one of the pair. A response of this shape is what the Claude API sends back when a call to its beta Delete a Vault endpoint, `DELETE /v1/vaults/{vault_id}`, succeeds.